**Capping paginated results with a Java Stream pipeline**

Developers who prefer Stream pipelines to loops can treat a multi-page Claude API list the same way as other Java data. To process at most 50 message batches, put `limit(50)` in the pipeline before `forEach`. The entry point in the Anthropic Java SDK's synchronous client is `page.autoPager().stream()`: `autoPager()` supplies items from all pages, fetching more when required, and `.stream()` exposes them as a Java Stream.

```java
BatchListPage page = client.messages().batches().list();
page.autoPager().stream().limit(50).forEach(batch -> System.out.println(batch));
```